A marketing operations lead spends her mornings in Claude drafting briefs, then switches to Adobe Workfront to look up projects and change tasks. She wants to know whether both jobs can happen in one place. The Claude marketplace on claude.com lists a plugin named Adobe Workfront, with the tagline "Manage planning, projects, tasks, and approvals." According to its listing, the plugin lets a user search, summarize, create and update five kinds of Workfront items directly from Claude: projects, tasks, workspaces, planning records and approvals. That covers both the reading and the editing she does by hand. The listing is at https://claude.com/marketplace/plugins/adobe-workfront, and it carries an "Add to Claude" link that opens in a new tab.